Starting work, checking on it and collecting its output could each be given a tool of its own by a Model Context Protocol (MCP) server in the time before tasks. A tracking token, for instance a job ID, tied the three calls together:

```text
start_long_running_tool                # begins the work, hands back the token
get_long_running_tool_status(token)    # reports the current status
get_long_running_tool_result(token)    # gives the result when one is available
```

SEP-1686 (created 2025-10-20) described this workaround as the splitting of a single `long_running_tool`, and it criticized the agent-driven polling that follows from it.